Clicking **Log out of all devices** on claude.ai can affect more than the user's sessions there. An app that uses Sign in with Claude (beta) may afterward find that refreshing this user's tokens fails with `invalid_grant`. The code is the same one returned after the user unlinks the app, or when the refresh token has expired or been replaced. The app's response doesn't depend on which cause applies: it treats the user as signed out and sends them to sign in again with offline access, which lets the app keep its access.